Building a review form for a renewable energy developer, an engineer searches an employee's appeal for more Claude usage to find how much was asked for, and finds no such field. As a workaround he writes a higher cap directly, but the appeal stays open.

Both observations match how the Spend Limits API works for Claude Enterprise organizations. An increase request carries no requested amount, so the admin chooses the new limit. Setting a limit directly with `POST /v1/organizations/spend_limits` does not transition a pending request.

The call that resolves it is `POST /v1/organizations/spend_limit_increase_requests/{id}/approve`. It writes a per-user spend limit for the requester at the `amount` the admin supplies and moves the request to `approved`. The form therefore needs an amount input, sent as a string in minor units (`"75000"` is $750.00 USD). The Enterprise Admin API key must have `write:spend_limits`.